**`mcp-proxy listening`: present or absent after a recreate**

`mcp-proxy listening` passes the proxy check when it shows in the output of the recreate command for a Docker Compose Claude Enterprise MCP tunnel:

```bash
docker compose stop tunnel-client &&
  docker compose up -d --force-recreate mcp-proxy tunnel-client &&
  sleep 5 && docker compose logs mcp-proxy
```

If the line is missing, run `docker compose stop tunnel-client` so the host takes no requests. Correct the error, then run the whole command above once more.